A cloud administrator, Yusuf, is staring at a permission-denied error for a reporting job. The job's account is plainly granted access, and he is tempted to widen the grant just to make the error go away.

For a permission error that "can't be happening", the `incident-investigate` checklist in Anthropic's claude-tag-oncall plugin offers a reminder: identity through a proxy is the last hop's. The receiver sees the identity of whatever contacted it last, such as a proxy or a forwarding service account, and not the identity of the originator. The originator's access can be entirely correct while a different principal, meaning the identity being authorized, is the one refused.

The checklist's step is to read the receiver's own log for the principal that actually arrived, and to do so before touching any grant. Yusuf's next move is that log.